A newsletter service runs a nightly job that has already gathered a dozen articles on a topic and needs a sourced digest. The developer has built a fake lookup tool whose only purpose is to hand those articles to Claude.

The Claude Messages API accepts `search_result` blocks, which hold citable text with a `source` and `title`, directly in a user message as top-level content. No tool is involved: the job places the blocks in the message's `content` array beside a `text` request for the digest.

Top-level search results suit three cases. One is pre-fetched content, when the results are already in hand. Another is processing multiple search results at once, as with the dozen articles. The third is testing citation behavior with known content, so the developer can send a fixed article and inspect what gets cited. Managed Agents differs: it accepts search results only in tool results.